Before guaranteeing a consultation on a Messages API request, check the executor model and the thinking mode. A model that rejects forced tool use rules it out. So does manual extended thinking, set as `thinking: {type: "enabled"}`, rather than adaptive thinking. In both cases the API answers with `400 invalid_request_error`. When neither applies, the beta advisor tool can be forced with `{"type": "tool", "name": "advisor"}`. That value goes in `tool_choice`, which Java and PHP spell `toolChoice` and C# and Go spell `ToolChoice`.